A public library's developer is scripting an agent that rewrites reading lists until they meet a librarian's criteria. A dated string keeps appearing in sample code, and the developer is tempted to delete it as clutter.

That string, `managed-agents-2026-04-01`, is the beta header required for the outcomes feature of Claude Managed Agents, where a grader scores work against a rubric and the agent revises. Beta headers give access to experimental features and new model capabilities before these become part of the standard API, and outcomes are in beta on every model.

The same header matters when collecting results. Filtering the Files API list by `scope_id` requires it on that request, so this Python SDK call goes through the `beta` namespace and passes the header explicitly:

```python
files = client.beta.files.list(scope_id=session.id, betas=["managed-agents-2026-04-01"])
```